Ten minutes after a small YAML edit, a florist's delivery-notes agent is down because its server exits during startup. The developer had expected a bad option to be skipped.

A self-hosted Claude Managed Agents server refuses to start in three configuration cases, which make a short checklist.

First, the settings file has a key that the server doesn't know, such as a misspelled one. The error says where that key is, so read it first.

Second, a setting labeled "Environment only" was written into the file. Take it out and supply it as an environment variable.

Third, a setting tied to one provider, store, or secret manager is set while another is in use. A setting labeled `bedrock` only, for example, stops the server when the provider is a different one. Remove the setting that doesn't match.